**Q: When integration-management parses a purchase agreement, how do consents and post-closing obligations end up in the tracker's fields?**

The integration-management skill, in the corporate-legal plugin of Anthropic's claude-for-legal repository, handles them separately during `--init`. For each entry in the purchase agreement's Required Consents schedule, Claude is told to record the counterparty name, contract type and contractual deadline, with these fields set:

```yaml
required_consent: true
pa_deadline: "[YYYY-MM-DD]"
```

Each post-closing obligation becomes a workplan item instead. Claude places it in the phase (Day 1, 30, 90 or 180) that matches its deadline and tags its `deadline_basis` field as `pa-obligation`, which marks the deadline as coming from the purchase agreement.